# Questions and answers: POST calls under `client.Beta` in the Anthropic Go SDK

**Which request creates a dream?**
In anthropic-sdk-go, dreams are a beta resource of type `anthropic.BetaDream`. Calling `client.Beta.Dreams.New(ctx, params)` with `anthropic.BetaDreamNewParams` sends POST /v1/dreams, and the return values are `(*anthropic.BetaDream, error)`.

**Is revealing a tunnel's token a GET request?**
No. The beta method `client.Beta.Tunnels.RevealToken(ctx, tunnelID, body)` sends POST /v1/tunnels/{tunnel_id}/reveal_token, and its last argument is `anthropic.BetaTunnelRevealTokenParams`.

**How does rotation differ in code?**
The method name, params type and final path segment change. `client.Beta.Tunnels.RotateToken(ctx, tunnelID, params)` takes `anthropic.BetaTunnelRotateTokenParams` and sends POST /v1/tunnels/{tunnel_id}/rotate_token. Revealing and rotating share a return type, `*anthropic.BetaTunnelToken`.

**What sends a response to a compliance review case?**
That is `client.Beta.Compliance.Review.Cases.Respond`, a beta method whose arguments are a context, a `caseID` and `anthropic.BetaComplianceReviewCaseRespondParams`. It targets POST /v1/compliance/review/cases/{case_id}/respond. The result uses the case type itself: `(*anthropic.BetaComplianceReviewCase, error)`.

**Which verb changes a user profile's Google data controls?**
POST does. `client.Beta.UserProfiles.Providers.Google.DataControls.Update(ctx, userProfileID, params)` takes `anthropic.BetaUserProfileProviderGoogleDataControlUpdateParams` and posts to /v1/user_profiles/{user_profile_id}/providers/google/data_controls. Reading them is a GET on that path through `DataControls.Get`, which takes the same `userProfileID` and `anthropic.BetaUserProfileProviderGoogleDataControlGetParams`. These two beta methods each return `*anthropic.BetaGoogleManagedDataControls` plus an error.

```go
token, err := client.Beta.Tunnels.RevealToken(ctx, tunnelID, revealParams)
answered, err := client.Beta.Compliance.Review.Cases.Respond(ctx, caseID, respondParams)
```